Not every platform signs in to Anthropic's command-line tool the same way when setting up Claude Managed Agents from files. A team on Claude Platform on AWS skips the login command and sets two variables, `AWS_REGION` and `ANTHROPIC_AWS_WORKSPACE_ID`. A team on Claude Models on Google Cloud (Anthropic managed) skips it too, uses the latest CLI release and follows that platform's separate setup. The command replaced in both cases is `ant auth login`. The `ant apply` flow also has a minimum version, 2.18.0, which `ant --version` confirms.